`context: fork` in a skill's frontmatter took on a new default in Claude Code 2.1.218, released July 22, 2026: skills declared with it ran in the background. The opt-out was made per skill, by adding `background: false` to that skill. This frontmatter shows a forked skill that opts out of background running:

```yaml
---
context: fork
background: false
---
```